# Worked example: three repositories, three source-control fixes in Claude Tag

Dana administers Claude Tag, which runs Claude in her company's Slack channels. She has granted three repositories to an engineering channel and tested in a new thread, yet Claude can't read any of them. One request returned a 403, and the others were reported as not available or not configured.

Those reports direct her to the GitHub App installation, because the app's repository selection is upstream of the grant in Claude. She opens `claude.ai/admin-settings/source-control`, where each organization that owns a repository should show **Connected** in the **GitHub** section.

**First repository.** The owning organization's row reads **Needs permissions**, so the install is waiting on a GitHub organization owner. An owner would click **Review permissions** and approve it on github.com. Dana isn't an owner of that organization, so she clicks **Not the GitHub owner? Send instructions**, clicks **Copy message** in the dialog, and sends the copied request to a colleague who is.

**Second repository.** Its organization doesn't appear on the page at all, so the app needs installing. Dana uses the **Add organization** button beside the **GitHub** heading. Had no GitHub account been connected yet, that same button would read **Connect**.

**Third repository.** This one lives on the company's GitHub Enterprise Server (GHE). The github.com App install doesn't cover GHE repositories, so neither of the earlier fixes is relevant. Dana instead confirms that the GHE host is registered.